The `tools` array of a Model Context Protocol (MCP) sampling request holds tool definitions that are scoped to that sampling request. They do not need to correspond to registered tools, so a server can designate tools specially for the generation it is requesting from the client's LLM. Such a request may go only to clients that declare `sampling.tools`. The Sampling feature itself is deprecated as of protocol version `2026-07-28`.